**Greenfield project: build a summarizer or not?**

*I've shipped plenty of LLM apps and always wrote my own history condenser. For a new Claude API project I'd summarize old turns and keep the newest ones. Any reason to change habits?*

For this design, yes. Your own summarizer, which sends its summary as a message of your own, is the choice when you already run one and it replaces the whole history with the summary. Your plan misses both conditions: nothing exists yet, and you intend to keep turns.

Keeping turns has a specific cost on models with preserved thinking, where the thinking in those turns fails the prefix check. Compaction on demand (beta) has Claude write the summary on the server, can keep recent turns, and lets them retain their thinking under specific conditions.